An elevator-maintenance dispatcher's Python script names the company's Amazon S3 bucket and gets rejected. The developer starts drafting a support ticket, but two rejections need only a fuller request body.

For customer-owned storage in Enterprise Frontier Safeguards (EFS, in beta), Admin API attach and Create Workspace requests can both return `human_review_on_with_external_storage`, meaning Anthropic Human Review is on. Set `human_review` to type `disabled` in the same request:

```python
client = anthropic.Anthropic()

workspace = client.beta.organization.workspaces.update(
    "wrkspc_01JwQvzr7rXLA5AGx3HKfFUJ",
    inference_data_privacy={
        "safeguards_storage": {
            "type": "external",
            "external_storage_id": "estrg_01SDCCSbTxrXDpWc1phhtcfK",
        },
        "human_review": {"type": "disabled"},
    },
    betas=["efs-2026-10-01"],
)
```

Both can also return `transcripts_storage_required`. Fix it by adding `transcripts_storage` to `inference_data_privacy` in that request, with type `external` and the same ID as `safeguards_storage`. The first successful attach ties the bucket to the organization, so treat it as permanent.